A platform engineer at a logistics company runs Claude on Google Cloud's Agent Platform. She has been asked to find where the API lets her control which encryption keys and storage buckets belong to a given user profile.

The beta Claude API has Data Controls endpoints for user profiles that cover this. They manage a profile's encryption keys and storage buckets for Claude on Google Cloud's Agent Platform, and they do so through two controls. The `cmek` control is the customer-managed encryption key control. The `storage` control is the customer-owned storage control.

Both controls share one path, `/v1/user_profiles/{user_profile_id}/providers/google/data_controls`. She sends a GET to it to read the keys, the buckets and each region's status. She sends a POST to it to turn a control on or off, or to change a region's key or bucket.